**Correct-looking JSON from a Windows script is treated as no response**

*Q: I've reread our Safety Case response field by field and it looks perfect. A teammate generated it on a Windows machine. Could that matter?*

It can, if the file was saved with Windows PowerShell 5.1. That version adds a byte order mark, an invisible marker at the start of a file. Enterprise Frontier Safeguards (beta) requires a response file to be plain JSON with no byte order mark, so the file is invalid and Anthropic treats it as no response. You get no message about it, and `status.type` in the Safety Case file stays `open`. Save the JSON again without the byte order mark and replace the file in `review-responses/` in your Case bucket. Do it while the Safety Case is open, because Anthropic ignores a response file written after it closes.